**Where the network switches sit**

A moving company's route-estimate tool will run Claude in a hosted workspace. The developer wants constrained network access while still permitting package managers and MCP servers, and she has been searching the agent definition for such settings. In Claude Managed Agents they are found on the environment, inside the `networking` object of a cloud environment's `config`.

Set that object's `type` to `"limited"` and add two boolean flags, `allow_package_managers` and `allow_mcp_servers`. With the Python SDK:

```python
import anthropic

client = anthropic.Anthropic()

environment = client.beta.environments.create(
    name="route-estimates",
    config={
        "type": "cloud",
        "networking": {
            "type": "limited",
            "allow_package_managers": True,
            "allow_mcp_servers": True,
        },
    },
)
```

Two `type` keys appear at different levels: the outer one is `"cloud"` and the one nested in `networking` is `"limited"`. Sessions use this environment by receiving `environment.id` as their `environment_id`.